An `assistant` message earlier in a Messages API request doesn't have to be something Claude produced, because the developer can write it. In this Python example for `claude-opus-5-6`, the "Hello!" turn is handwritten:

```python
message = anthropic.Anthropic().messages.create(
    model="claude-opus-5-6",
    max_tokens=1024,
    messages=[
        {"role": "user", "content": "Hello, Claude"},
        {"role": "assistant", "content": "Hello!"},
        {"role": "user", "content": "Can you describe LLMs to me?"},
    ],
)
```

The last message in `messages` is a special case. An `assistant` message placed last is a prefill, which is text for Claude to continue, and whether the API accepts one depends on the model.